Concert doors open in three hours, and a venue operator needs one settings change deployed so that Claude can reach the new stage-schedule server. Helm rejects every attempt with `chart reference digest mismatch`. The operator has already compared the chart version and digest in his command with the MCP tunnel releases list, and both are correct.

For MCP tunnels in Claude Enterprise, that result calls for contacting the Anthropic account team, and there is an interim route for a change that can't wait. He removes `:<chart-version>` from the chart address in the Helm command and keeps the digest that he verified earlier.

He should not swap in the registry's digest from the error text, because it can belong to a replaced chart. The interim route applies only after the version and digest have both checked out.